**Q: Can I drop my own spend guard now that I'm setting `output_config.task_budget` on Claude Opus 5.5? It looks like the API handles the cutoff for me.**

Keep the guard. A task budget (beta, header `task-budgets-2026-03-13`) on the Messages API is advisory: Claude Opus 5.5 receives a running countdown and paces its work against it, but the API does not stop the model when the count reaches the budget. The model can go over occasionally, when interrupting an action would be more disruptive than completing it.

The limit the API enforces is `max_tokens`, which truncates a response with `stop_reason: "max_tokens"`. It caps each individual request, while `task_budget` spans the full agentic loop, possibly many requests. The two values are independent, so use the budget as a pacing target and `max_tokens` as the ceiling.